**Annotated changelog: fixes to our history pruner**

Our pruner trims the `messages` array of a Claude Messages API agent that uses async tools (tools whose calls can outlast a turn), preserved thinking and compaction. A running result says that a call is still in progress, and a late result arrives later in the conversation.

**Removed: the "compact now" button.** It set the `compaction` parameter (compaction on demand), which isn't available with async tools. Any running or late result in `messages` makes that request return a 400 error, even with every call finished. We rely on the supported `compact_20260112` edit, which compacts at a token threshold.

**Changed: dropping messages before a `compaction` block.** Dropping them is normally allowed. The pruner now skips the drop when an async call was still running at the block, since the call needs those messages to accept results. The end of the call is not a signal to drop them.

**Fixed: rewriting open calls after a summary.** Dropping or editing a call that was running at the summary, or its latest result before that point, can fail the prefix check of preserved thinking.

**Fixed: tidying old results.** The check can also fail when we edit a result that comes before a response with a thinking block, or when we add or edit the wait tool entry. What a failure leads to depends on the model. Appending is safe: running and late results pass the check because they are new content at the end of the conversation.

**Known cost.** When a response ends at a `compaction` block and a late result comes right after it, the prompt cache can be invalidated from the call's latest result before the block on.